An operations analyst gets a chat alert each time her agent finishes. The alert says only "done", so she opens the transcript to read the final answer and check whether anything is still running or scheduled.

A `Stop` hook in the Python Agent SDK (`claude-agent-sdk`), a callback called when execution is stopping, can fill in the alert. Its input, `StopHookInput`, has three optional fields. `last_assistant_message` (`str`) is the text of Claude's last message. `background_tasks` (`list[BackgroundTaskSummary]`) lists in-flight background work in this session. `session_crons` (`list[SessionCronSummary]`) lists session-scoped scheduled tasks. Any of them may be absent, so defaults are needed:

```python
def alert_text(hook_input):
    message = hook_input.get("last_assistant_message", "")
    running = len(hook_input.get("background_tasks", []))
    scheduled = len(hook_input.get("session_crons", []))
    return f"{message} ({running} running, {scheduled} scheduled)"
```